Working out how much work a team can take on, by analyzing its workload and forecasting its utilization, is the job of one command in Anthropic's Operations plugin, published in the knowledge-work-plugins repository on GitHub. The user types `/capacity-plan` and then names the team or project to be covered. That team or project scope fills the `$ARGUMENTS` slot in the usage line:

```
/capacity-plan $ARGUMENTS
```